A developer building a recipe assistant opens his tracing dashboard after connecting it to the Claude API. Durations, statuses and token counts are all there, but he can't find what the user asked or what Claude answered, and he suspects a broken setup.

The setup works as configured. A telemetry destination, the OpenTelemetry endpoint registered with `POST /v1/organizations/telemetry_destinations`, has a setting `traces.content_mode` that decides what the exported spans contain. On create it defaults to `"metadata_only"`. In that mode, spans carry identifiers, timing, status, token counts and similar metadata. They don't carry prompt text, completion text, or tool inputs and outputs.

The other mode, `"content"`, adds message and tool content, though an organization with a data-handling restriction can't choose it. On an update, sending `null` for `content_mode` sets `metadata_only`:

```json
{"traces": {"content_mode": null}}
```